Configuring web search for Claude Managed Agents from Ruby, and using memory with a self-hosted sandbox, both became possible in Anthropic's Ruby SDK on 2026-08-19 with version 1.65.0. The underlying support for hosting a Managed Agents sandbox yourself was older: it shipped together with sandbox helpers on 2026-05-19, in version 1.42.0 of the Ruby SDK.